**Why a `claude -p` goal can seem frozen**

A quiet terminal during a long non-interactive `/goal` run in Claude Code doesn't necessarily mean that the work has stalled. Under the default text output, Claude's final response appears only once the loop is over, and a goal (a completion condition Claude pursues turn after turn) may take many turns to get there. To watch messages arrive as the loop progresses, append these flags to the `claude -p` command:

```bash
--output-format stream-json --verbose
```